Pruning old tool results, snipping history or deleting content after a cache breakpoint to cut cost invalidates later `thinking` blocks on Claude models with preserved thinking, Claude Haiku 5.5 included, and there is no technique that avoids the damage. A missing predecessor and a strip-and-retry that goes unrecorded also lack any workaround. A harness has to abandon these practices, although secrets, personal data and injected text must still come out of the history. The severity ranking places these causes in tier 4, named "stop".